Armanino's audit process, before the firm introduced its Claude-powered request tool, relied on auditors writing rejection emails by hand whenever clients sent incorrect documents. Those emails often needed review by a senior auditor. Each rejected item took 10-15 minutes, and a typical audit had 50-75 rejected items. The accounting firm repeated this work across thousands of audits each year.